**Telling whether an external key passed validation in the Claude API**

A KMS (key management service) roundtrip that fails and one that times out are reported with the same value, `"failure"`, and the accompanying `error` message is the place to look for more. When the encrypt/decrypt roundtrip against the configured key works, the value is `"success"` instead. These two strings are the only values of `status`, a field returned by the Claude API's Validate External Key endpoint, `POST /v1/organizations/external_keys/{external_key_id}/validate`.